A startup's CTO, Lena, is reviewing two complaints. Agent-written code often ignores the team's conventions, and getting it right takes many rounds of prompting that consume tokens, the units of text a model processes. She asks what outcome a context tool actually promises. Unblocked, a plugin on the Claude marketplace, states its promised result directly: "reliable code that reflects how your team actually builds software, generated with fewer tokens and less back-and-forth." It ties this result to its method, in which context is ranked, compressed and assembled server-side before it reaches the agent, so the agent reasons over higher-quality input. These are Unblocked's claims about its own product. They match both of Lena's complaints: code that fits the team's practice, and fewer tokens and exchanges to produce it.